**If a Claude for Manufacturing report has nothing to put under open maintenance work orders, why not leave it blank? And is an empty field really so different from a zero?**

The plugin's shared guidance, `absent-is-not-zero.md`, warns that an empty section reads as good news. A missing "open maintenance work orders" line is taken to mean "no open maintenance" when the truth may be "we could not see it." Skills are told to say which of the two it is, every time.

On the second point, the guidance holds that zero and absent are different facts and that most systems conflate them. The skill has to decide which is plausible. A part with genuinely zero production is possible, but a field the customer never populated is far more common.